**Q: Where should I look first to speed up a multi-turn, tool-using agent on the Claude API? I've been shaving words off the prompt.**

Count the model calls per task. For a multi-turn agent, that number is often the dominant term in latency, because every call pays its own time to first token (TTFT), the wait before output starts. An agent that needs twelve calls pays that wait twelve times.

Agent-loop efficiency has two aims: fewer calls, and calls that overlap. To cut calls, prefetch predictable tool results into the first user turn, or have tools return more per call, balanced against the added input tokens. To overlap work, run independent subtasks concurrently as separate requests. Check such changes on your eval, since they alter what the model sees.